After a merger, a coworking-space operator has one team on Claude Platform on AWS and another on Claude Models on Google Cloud (Anthropic managed). Both need the same desk-booking agent, and someone has been keeping a checklist of manual setup steps per cloud. The Anthropic Terraform provider supports the same Claude Managed Agents building blocks on both platforms:

* agents: `anthropic_beta_agent`
* environments: `anthropic_beta_environment`
* vaults and their credentials: `anthropic_beta_vault`, `anthropic_beta_vault_credential`
* skills: `anthropic_skill`
* memory stores and memories: `anthropic_beta_memory_store`, `anthropic_beta_memory`

`anthropic_workspace`, `anthropic_external_key` and `anthropic_telemetry_destination` are usable on both as well, and so are any data sources that these types have. The types with `beta_` in the name call a beta API. Both teams can therefore replace the checklist with Terraform resources of the same types.